A consultant regularly inherits software that he has never seen, where the documentation may describe how things worked long ago. He wants to study how an agent gets its bearings in such a project, and how to hand it more material once the work is already under way.

In the anthropics/claude-cookbooks repository, the Claude Managed Agents notebook `CMA_explore_unfamiliar_codebase.ipynb` addresses both wishes. Its subject is grounding an agent in an unfamiliar codebase, and the example contains a planted stale-doc trap, a deliberately outdated piece of documentation. The planted-trap fixtures that the guided tutorials read from live under `example_data/`.

His second wish is covered in the sidebar. Managed Agents runs an agent in sessions that persist files, tool state and conversation across turns, and the sidebar shows how to add resources to a running session via `sessions.resources.add`.